**Q: I lead a small team and we all have Claude Cowork now. I assumed the webinar "Claude Cowork in an Hour: Where do I start?" was only for people handling a department-wide rollout. Is that right?**

No, the audience is wider than that. Anthropic's webinar "Claude Cowork in an Hour: Where do I start?" is for anyone who has access to Claude Cowork and isn't sure what to do with it yet. People rolling it out to their department are one of the groups Anthropic names, alongside individual contributors and team leads, so your role is covered. The deciding factor is your stage with the product: the session is meant for people who are past "what is this" and stuck on "what now."